A developer who migrates a Claude Opus 4.6 application to adaptive thinking and later reverses the decision will see a prompt cache miss at each switch. One comes with the first Claude API request sent with `thinking.type` set to `"adaptive"`. The other comes with the request that follows the return to `"enabled"` and `budget_tokens`, the deprecated extended thinking setup. Both have one cause, which is that the cached prompt includes the thinking settings. Claude Sonnet 4.6 behaves the same way in both directions.